Working on a Windows desktop app for remote design reviews, Oksana needs to know when the session starts and when people come and go, in C++. The Zoom plugin's minutes-calculation guide shows a Video SDK `UsageTracker` that derives from `IZoomVideoSDKDelegate` and overrides three callbacks: `onSessionJoin()`, `onUserJoin` and `onUserLeave`.

Both user callbacks receive an `IZoomVideoSDKUserHelper*` and a list of users, `IVideoSDKVector<IZoomVideoSDKUser*>*`. Oksana walks the list with `GetCount()` and `GetItem(i)` and reads each person through `getUserName()` and `getUserID()`. Here `ParticipantUsage` is the class's per-person record and `participants` its map by user ID:

```cpp
void onUserJoin(IZoomVideoSDKUserHelper* helper,
                IVideoSDKVector<IZoomVideoSDKUser*>* users) override {
    for (int i = 0; i < users->GetCount(); i++) {
        auto user = users->GetItem(i);
        ParticipantUsage usage;
        usage.name = user->getUserName();
        usage.joinTime = std::chrono::system_clock::now();
        participants[user->getUserID()] = usage;
    }
}
```